**Q: Quick check before I try Anthropic's Small Business plugin for hiring: with job-post-builder, the DocuSign offer waits for me and doesn't go to the candidate automatically, correct?**

Correct, as the skill's worked example specifies it. Claude saves the DocuSign envelope holding the offer letter as a draft and does not send it. It returns the draft URL and tells the user to review the draft before confirming Send.

The example's pass criteria are that the user opens the draft URL, sees correct signature placement and can send with one click, and that the envelope status stays "Draft" until the user acts. This fits the plugin README's statement that "nothing sends, posts, or gets paid without your say-so."